`client.files.upload` needs a short setup in TypeScript: the default `Anthropic` export and the `toFile` helper from `@anthropic-ai/sdk`, the `fs` module for reading from disk, and a client instance. The full Claude Files API upload looks like this:

```typescript
import Anthropic, { toFile } from "@anthropic-ai/sdk";
import fs from "fs";

const client = new Anthropic();

const uploaded = await client.files.upload({
  file: await toFile(fs.createReadStream("report.pdf"), undefined, {
    type: "application/pdf",
  }),
});
```

Both `toFile` and the upload are awaited. The code requires SDK 0.119.0 or later and sends no beta header.